**Choosing a value for `preferredNotifChannel` in Claude Code**

`preferredNotifChannel` controls how Claude Code notifies you when a task completes or a permission prompt is waiting. It is a string, it can go in user, project, local, or managed settings, and `/config` shows it as **Local notifications**. Notifications from a mod go through the same choice. Pick a value by what you want to happen:

| What you want | Value |
| :- | :- |
| Let Claude Code decide from the terminal it detects | `"auto"` (default) |
| The bell character, in any terminal | `"terminal_bell"` |
| An iTerm2 desktop notification | `"iterm2"` |
| An iTerm2 desktop notification plus the bell | `"iterm2_with_bell"` |
| A Kitty desktop notification | `"kitty"` |
| A Ghostty desktop notification | `"ghostty"` |
| No notification | `"notifications_disabled"` |

Keep `"auto"` if you use iTerm2, Ghostty, or Kitty and a desktop notification is enough, since Claude Code sends one when it detects any of the three. Terminal.app is a special case: `"auto"` rings the bell there only when you have turned Terminal's audible bell off. In any other terminal, `"auto"` stays silent, which makes `"terminal_bell"` the value to choose.

An iTerm2 user who wants both the desktop notification and the bell names that combination explicitly:

```json
{
  "preferredNotifChannel": "iterm2_with_bell"
}
```

If you have used Claude Code for a long time, an older version may have left a value for this key in `~/.claude.json`, and Claude Code still reads it. The same is true of `inputNeededNotifEnabled`, the separate setting for phone push notifications about waiting prompts and questions.